**`configs` without `default_config`**

A `configs` array used alone, with `default_config` omitted, is the way to disable specific tools of a Model Context Protocol server in Claude Managed Agents (beta). Each tool to be turned off gets an entry with `enabled: false`. Tools that are not listed stay enabled, because an `mcp_toolset` enables everything the server exposes by default.

```json
{
  "type": "mcp_toolset",
  "mcp_server_name": "github",
  "configs": [{ "name": "delete_repository", "enabled": false }]
}
```